**Can't find `bundles.create()` for Claude Tag. Missing something?**

Creating a Bundle, a named set of access for Claude in Slack, happens in claude.ai. Organization owners and Claude Tag admins do it there, and claude.ai is the only place where they can delete a Bundle.

The Claude Tag API (beta, Claude Enterprise organizations only) picks up once the Bundle exists. It attaches the Bundle to Slack channels or workspaces, detaches it, and changes parts of it, including:

- Instructions for Claude
- GitHub repositories
- Plugins that the Bundle loads
- Credentials for outside services
- Allowed and blocked domains

A workable split is to have an owner or admin make the Bundle in claude.ai, then let your code handle attachments and edits.